**Q: I already wrote a parser for the objects that come back when I list local sessions in the Claude Compliance API. I assume fetching a single session gives a richer, differently shaped object, so I need a second parser?**

One parser covers both. `GET /v1/compliance/apps/sessions/local/{local_session_id}` returns the same session object that the list endpoint returns, and `user.email_address` is resolved the same way in both places. The shape matches, but the value of `updated_at` can differ. On the list endpoint it is a lower bound that can momentarily lag for a session that is still active, and for a session with `truncated` set to true it can differ between the list and retrieve endpoints.